# Briefing: Four Steps Outside the single-cell-rna-qc Workflow

**Subject.** The single-cell-rna-qc skill belongs to the bio-research plugin in Anthropic's knowledge-work-plugins repository and covers quality control (QC) of single-cell RNA-seq data. Its scverse QC guidelines list four advanced QC considerations that the workflow does not include: ambient RNA correction, doublet detection, cell cycle scoring and batch correction. For each one the guidelines name other tools and state when the step applies.

**Ambient RNA correction.** This step removes contamination from lysed cells. It applies when background RNA is high in droplet-based data. The tools named are SoupX, CellBender and DecontX.

**Doublet detection.** A multiplet is two or more cells captured in one droplet, and doublet detection identifies and removes multiplets. The guidelines describe it as "Always recommended for droplet-based data" and point to scDblFinder, scrublet and DoubletFinder.

**Cell cycle scoring.** When cell cycle effects confound the biological signal, the guidelines direct users to scanpy's `score_genes_cell_cycle`. Scoring makes it possible to regress out cell cycle phase or to account for it.

**Batch correction.** Data integrated from multiple batches or experiments calls for this step, which removes technical batch effects while preserving biology. Harmony, scVI and ComBat are the listed tools.

**Planning note.** The four steps have different triggers. Doublet detection depends only on the data being droplet-based. The other three depend on a condition in the dataset or the study design: high background RNA in droplet-based data, confounding by the cell cycle, or integration across batches or experiments. A dataset that has passed the skill's QC workflow has received none of the four from that workflow.